**Where a content change goes in a differentiated lesson**

When lesson content changes after the documents have been produced, Anthropic's k12-lesson-differentiation skill has Claude make the change in the underlying file before anywhere else. The same discipline governs the original build: Claude is told not to re-type lesson content from memory into any document, because all four documents in the set come from one file. That file, which both originates the documents and receives each later edit first, is `differentiation.json`.